# Code Review: Porting a Managed Agents Client from Python to Go

This review covers a port of a Claude Managed Agents (beta) integration from the Python SDK to the Go SDK. The author drafted a list of Go names by analogy with the Python ones, and several guesses were wrong.

```
Purpose                    Drafted Go name
stream session events      client.Beta.Sessions.Events.Stream
attach session resource    client.Beta.Sessions.Resources.New
remove an agent            client.Beta.Agents.Delete
remove a session thread    client.Beta.Sessions.Threads.Delete
```

**Event streaming.** Python calls this `client.beta.sessions.events.stream`, but Go names it `StreamEvents`. Please use `client.Beta.Sessions.Events.StreamEvents`. The thread-level stream is likewise `client.Beta.Sessions.Threads.Events.StreamEvents`.

**Session resources.** Python's `create` usually becomes `New` in Go, but session resources never had a `create`. The Python and TypeScript method is `client.beta.sessions.resources.add`, and the Go counterpart is `client.Beta.Sessions.Resources.Add`.

**The two `Delete` calls.** Neither method exists. Agents and Session Threads can only be archived, so these become `client.Beta.Agents.Archive` and `client.Beta.Sessions.Threads.Archive`. Since an archived agent cannot be restored, the wrapper function should say "archive" in its name.

**Self-hosted worker.** The Python service imports the worker class for self-hosted environments like this:

```python
from anthropic.lib.environments import EnvironmentWorker
```

The name `EnvironmentWorker` stays the same in Go, where it comes from `anthropic-sdk-go/v2/lib/environments`. If the planned TypeScript port goes ahead, its import path is `@anthropic-ai/sdk/helpers/beta/environments`.

The corrected list follows.

```
client.Beta.Sessions.Events.StreamEvents
client.Beta.Sessions.Resources.Add
client.Beta.Agents.Archive
client.Beta.Sessions.Threads.Archive
```